**Question:** Status says `requires_action`, yet one thread shows `budget_reached`. Bug? Will my tool confirmation even go through?

**Answer:** That's the intended behavior, and the confirmation will be accepted. For a budgeted multiagent session in Claude Managed Agents (beta), a pending ask takes priority over the cap: with one thread waiting on `requires_action` and another paused at `budget_reached`, the session-level report is `requires_action`. The waiting request still needs your answer. Answering it counts as a settle event, meaning an event that settles work already in progress, and the budget doesn't block those. The events accepted at the cap are `user.tool_confirmation`, `user.tool_result`, `user.custom_tool_result` and `user.interrupt`. Work that the budget paused resumes once you change or remove the budget.